A process engineer's routings state that a press runs a number of pieces each hour, but the destination column expects time for each piece. He worries that the figure will be discarded or dropped into a column where it means something else.

The custom-connector skill in the Claude for Manufacturing plugin names this case among the items to "Review, never drop or force" while mapping fields onto its consolidated dataset schema. The list covers rate-based routing standards, cost elements such as material burden, lower-level assembly costs rolled into a parent, and units.

For the engineer's routing, the skill is specific. Pieces per hour becomes time per piece through a stated transform, so the conversion is written down in the mapping. The original value is kept beside the converted one, which leaves both figures visible on the same row.